Aisha reviews a Terraform plan that shows her team's organization webhook being destroyed and created again. The receiving service already holds a signing secret from months ago, and she asks whether that secret will keep working.

It won't carry over. When Terraform replaces an `anthropic_beta_organization_webhook` resource in the Anthropic Terraform provider, the result is a brand-new endpoint with its own new signing secret. Terraform doesn't store that secret, so the regeneration step has to be repeated after each replacement, not just after the first creation. Once the apply finishes, Aisha takes the new resource's `id`, calls

```
POST /v1/organizations/webhooks/{webhook_endpoint_id}/regenerate_signing_secret
```

and stores the value it returns in place of the old one. Deliveries can start before she does this, and they can't be verified until she does.